The Python SDK's `update` method on `client.organization.workspaces.rate_limits` sets and clears workspace overrides through Claude's Rate Limits API, using Admin API credentials. Its positional argument is the rate limit ID, while `workspace_id` and `limits` are passed by keyword. Here the ID points to the Claude Opus 5.5 group, which covers Claude Opus 5.6 too; requests per minute becomes 2,000 and the input tokens per minute override is cleared. Claude Platform on AWS doesn't support setting these limits.

```python
client = anthropic.Anthropic()

entry = client.organization.workspaces.rate_limits.update(
    "rlt_01NwFawrTvAijwqn8AjKVBPS",
    workspace_id="wrkspc_01JwQvzr7rXLA5AGx3HKfFUJ",
    limits=[
        {"type": "requests_per_minute", "value": 2000},
        {"type": "input_tokens_per_minute", "value": None},
    ],
)
```